**I thought Claude's voice mode was English-only. My mother speaks Tamil. Is that still the case?**

No, Tamil is supported. Claude's voice mode for spoken conversations handles these languages on all plans, across Claude Mobile, Claude Desktop, and the web, with every language other than English in beta: Amharic, Arabic, Belarusian, Bosnian, Bulgarian, Cantonese, Catalan, Chinese (Mandarin), Croatian, Czech, Danish, Dutch, Egyptian Arabic, English, Estonian, Finnish, French, German, Greek, Hebrew, Hindi, Hungarian, Indonesian, Italian, Japanese, Kannada, Korean, Latvian, Macedonian, Malay, Marathi, Norwegian, Persian, Polish, Portuguese, Romanian, Russian, Serbian, Slovak, Slovenian, Spanish, Swahili, Swedish, Tagalog, Tamil, Telugu, Thai, Turkish, Ukrainian, and Urdu.